beets, a Python 2 codebase of about 19,000 lines, was used for a Python 2 to 3 trial of Anthropic's code-modernization plugin for Claude Code. Only 3 files in the whole tree failed to compile on Python 3, which made the move an uplift (a version move that keeps the code) rather than a rewrite. No existing test could run on Python 3 yet, and the test machine's package index refused the packages they needed. The plugin reported this and did not claim a pass.